Some integrations cannot turn thinking on for Claude Opus 5, which exposes them to occasional tool calls typed as text and to leaked internal XML tags. Three directions help: permission to speak before a call, an alternative to forcing a call when no tool fits, and a general ban on internal tags. A single combined instruction carries all three: "When you use a tool, you may say a brief sentence first. If no tool can express what the user asked for, say so instead of guessing. Do not include internal or system XML tags in your response."